**Finding pre-built legal skills for Claude**

Before authoring a legal skill for Claude from scratch, a team can check whether a pre-built one already exists. Anthropic's guide "Claude for the legal industry" names a resource that it considers useful for that search: a public collection of community-contributed skills, offered by Anthropic and called the Claude skills catalog.